`comments_status` is a top-level string in a Security posture response from Claude Platform's Compliance API, and it tells whether attestation comments were read. It sits beside `type`, whose value is fixed at `security_posture`, and `organization_id`, which holds the UUID of the organization. This excerpt shows the three fields:

```json
{
  "type": "security_posture",
  "organization_id": "91012d09-e48b-438e-a489-1bebfd8fa6f9",
  "comments_status": "not_enabled"
}
```